**Letting the server try another model after a policy decline**

When a requested Claude model declines for policy reasons, the beta Messages API can retry on substitute models server-side. The feature is opt-in. The request lists the substitutes in order, and each later one is attempted when the one before it has declined too. Support varies by model: sending such a list to a model without fallback support produces a 400 error. The list goes in the body parameter called `fallbacks`.

```json
{
  "model": "<requested model>",
  "fallbacks": [{"model": "<substitute model>"}]
}
```